**Onboarding memo: what our tutoring app does when Claude Fable 5 refuses a request**

Welcome to the team. Our app streams answers from the Claude API, and you will soon meet the code that deals with refusals, so here is the background.

When a request is refused, we fall back, meaning that another model gets the request. With Claude Fable 5 there are two places where that can happen. One is the server and the other is the SDK. Before you change anything in this area, read the Claude cookbook guide "Classifier fallback and billing for Claude Fable 5", which walks through detecting a refused request and falling back to another model.

We chose the server-side option, and it works together with streaming. Our answer panel has three jobs:

- **Display text as it streams.** The student reads the answer while it is still arriving.
- **Mark the handover.** Another model can take over partway through a response. The panel draws a divider at the point where that happens.
- **Identify the model that answered.** A streamed response with server-side fallback lets the application find this out, and we show that model's name under the answer.

New engineers tend to get the third job wrong. It is tempting to label each answer with the model that we named in the request. Since a different model may have taken over during the response, that label can be false. Always use the model that actually answered, both in the panel and in our logs.

The Claude Platform example "Streaming a response with server-side fallback" covers the same three jobs and is a good companion to our panel code.